**Q: With several bundles overlapping, how can I tell whether Claude Tag can actually write to a repo in a given channel?**

Check the channel's own page. In **Organization settings > Claude Tag**, go to **Claude's access > Channels** (`claude.ai/admin-settings/claude-tag?access=channels`) and open the channel. Its **Claude's access** table marks a GitHub repository **Read-only** when nothing that applies to the channel gives Claude write access to it.

This view matters because a single bundle's setting doesn't tell you the outcome. A repository can be **Read-only** in one bundle and still be writable in the channel, if another applicable grant gives it at **Read and write** or covers it through **Every repository in**.